**`loginExpiresAt` and `credential_expires_at` in Claude Code**

`loginExpiresAt` and `credential_expires_at` both report the date on which a stored claude.ai sign-in ends. Claude Code 2.1.318, released November 4, 2026, added them in two places: `loginExpiresAt` appears in the output of `claude auth status`, and `credential_expires_at` appears in the JSON results of `claude -p`.

```
claude auth status
```

The same release gave `claude -p` text output a one-line warning on stderr. That warning starts 10 days before the stored claude.ai sign-in ends.